Several hours into a long migration with Claude, an engineer named Farah worries that the conversation is about to run out of room. Her habit has been to write her own recap, start a fresh conversation, and paste the recap in.

In the Code tab of Claude Desktop, that manual step isn't needed. When a session's context fills up, Claude automatically summarizes the conversation and continues working, a process called compaction.

Farah can also choose the moment herself. If she has just finished the first half of the migration and wants room for the second, she types this command:

```
/compact
```

It triggers the summarization earlier than it would happen automatically and frees up context space in the same session.